Signature verification of a Claude Enterprise MCP tunnel release stops at the images Anthropic publishes. Once you add a forward proxy's CA certificate and build the result yourself, the new image is unsigned by Anthropic and lies outside that check. Verify the published release and keep its digests before you build. The job of keeping the result up to date also falls to you, for each custom `tunnel-gateway` or `tunnel-client` image.